**Getting both meaning and exact terms from one question**

To improve retrieval accuracy in a RAG (retrieval-augmented generation) pipeline built with the Claude API, a developer can avoid choosing between searching by meaning and searching by exact words. The same user question goes through a semantic search and a lexical search at the same time, and their outputs are merged afterward. Claude Academy calls this parallel-then-merge approach a hybrid search strategy.